Claude Code auto mode, in which Claude applies changes from an approved plan without per-edit prompts, becomes the default for routine work as guardrails mature, according to Claude Academy's AI-native SDLC playbook. The guardrails are a tuned `CLAUDE.md`, skills that encode policy, hooks that block unsafe actions, and a test suite Claude can run. Routine work here means a tight `spec.md`, a small blast radius, and code the tests already cover.